Access to a Claude for Education account, which comes through a university's partnership, can be taken away from an individual user when that becomes necessary. The authority to do so rests inside the university, with the role its organization has designated to manage accounts and data. That role is called the Primary Owner.